**Agent Sandbox `v1alpha1` and GKE automatic upgrades**

`v1alpha1` is the earlier API of the Agent Sandbox add-on on Google Kubernetes Engine (GKE), and GKE's automatic upgrades replace it with `v1beta1`. Self-hosted Claude Managed Agents depends on that add-on for its sandboxes, the pods where a worker runs an agent's shell and file tools. The sandboxes therefore have to move as well. Migration is required if the cluster still uses `v1alpha1`, or if any install of the sandbox Helm chart does.